# Pairing session: one fix uncovers a second problem (Anthropic TypeScript SDK)

Ines and Tom are looking at a script that asks `claude-opus-5-6` for a long screenplay draft through the Anthropic TypeScript SDK.

```typescript
const response = await client.messages
  .create({
    max_tokens: 30000,
    messages: [{ role: "user", content: "Draft act one." }],
    model: "claude-opus-5-6"
  })
  .asResponse();
```

**Tom:** It fails at once with an `AnthropicError`.

**Ines:** The request never left your machine. The SDK estimates from `max_tokens` how long a non-streaming Messages call could run. Past 21,333 the estimate is over 10 minutes, and with no `timeout` set, it throws instead of sending.

**Tom:** Why does it care?

**Ines:** Some networks might drop a connection that sits idle. You could end up with a failure or a timeout and no response from Anthropic. For longer-running work, the streaming Messages API is the suggested route.

**Tom:** I want one finished message, though.

**Ines:** Streaming gives you that, and it's the recommended fix. Use the helper and wait for `finalMessage()`. You'd pass `stream: true` instead if you wanted to read the events yourself.

```typescript
const stream = client.messages.stream({
  max_tokens: 30000,
  messages: [{ role: "user", content: "Draft act one." }],
  model: "claude-opus-5-6"
});
const message = await stream.finalMessage();
```

**Tom:** My `.asResponse()` was there to read headers. Can I add it back?

**Ines:** No. That method belongs to `APIPromise`, the promise most SDK methods return, and `client.messages.stream()` doesn't return one. Call `.withResponse()` on the stream to get the response headers.

**Tom:** Is our tool loop the same?

**Ines:** `client.beta.messages.toolRunner()` has no `.asResponse()` either, but there you read headers through SDK middleware.